**Q: I assumed `created_at` on an `anthropic_access` event is the moment an Anthropic reviewer opened our content, and that it shows up instantly. Right?**

Wrong on both counts. On these Access Transparency activities in the Compliance API Activity Feed, `accessed_at` is when the access occurred, while `created_at` is when Anthropic recorded the event. Both are RFC 3339 strings, and the string `id` uniquely identifies the activity:

```json
{
  "id": "activity_013b013744txqZtFHLUaRqLr",
  "created_at": "2026-06-08T17:12:09.812446Z",
  "accessed_at": "2026-06-08T17:12:06.478035Z"
}
```

Visibility is a third moment. An event usually appears in your feed shortly after `created_at`, but it can lag, and `accessed_at` might be earlier than when the activity becomes visible to you.